A TypeScript writing assistant has a Stop button. When an author clicks it, the server code quits reading Claude's streamed reply and abandons the stream object, then tries to send the author's next instruction. The app uses the message thread helper, `client.beta.messages.thread(...)` in `@anthropic-ai/sdk` 1.2.0 or later. Message threads are a beta Messages API feature that stores a conversation on the server for a short time, so that each later request sends only new messages. With the helper, a streamed turn has to be finished in one of two ways: the code reads the stream to its end, or it closes the stream. Either action leaves the thread free for the next turn. The Stop handler should therefore close the stream before the next `thread.send(...)`. The helper leaves this step to the calling code in every SDK language that ships it.